**Can we run Anthropic Interviewer from our Claude for Work account?**

*A colleague mentioned doing an Anthropic Interviewer session on her personal Claude account. I manage our company's Claude for Work setup, and we also build on the Anthropic API. I assumed anything in the consumer app shows up for business customers too. Where do I find it?*

You won't find it in either place. Anthropic Interviewer is a research survey tool, and it runs on three plans: Claude Free, Claude Pro and Claude Max. It is not currently available for Anthropic's commercial products, and both of the ones you named, Claude for Work and the Anthropic API, fall into that commercial group. A personal account on Free, Pro or Max is the kind of account the tool runs on.